**Choosing among CoDesign's create, brand and animate skills**

The Claude marketplace listing for the CoDesign plugin shows six skills under what's included, next to the Codesign component itself: animate, api, brand, create, formats and guide. Each skill comes with a description of when to use it. Three of them make or change designs, and two questions separate those three.

**Does the design exist yet?**

If it does not, the skill is create. It is for requests to create, generate or make a new design from a prompt. Its description covers a deck or slides, a poster, a flyer, a social post, a business card and a video. The video examples given are an animated post, a reel, and a clip with music or voiceover.

**If the design exists, what should change?**

- *It should follow a brand.* The brand skill applies a brand kit or brand style to an existing CoDesign / CE.SDK design. The restyle is governed by rules and consists of recoloring, changing fonts, the logo, and treatment by role. A free-form style change falls outside what brand is for.
- *It should move.* The animate skill is for an existing CoDesign design that should gain motion. Requests that call for it include "animate this", "make it move", "motion version" and "make a loop of this".

**The overlap on video**

Both create and animate can concern video, and the starting point tells them apart. A reel requested from a prompt is a new design and belongs to create. A request such as "turn this post/poster/carousel into a video" starts from a design already in hand and belongs to animate.